A trainer preparing site staff for a drug study wants real illustrations of grave events that never lead to an admission, because new coordinators tend to look only for hospital stays.

The example definition of a serious adverse event (SAE) in the NIH/FDA protocol template, included in the clinical-trial-protocol skill of Anthropic's anthropics/healthcare GitHub repository, supplies them. It names allergic bronchospasm requiring intensive treatment in an emergency room or at home, blood dyscrasias or convulsions that do not result in inpatient hospitalization, and the development of drug dependency or drug abuse. These illustrate "important medical events", which may be considered serious when, based on appropriate medical judgment, they may jeopardize the participant and may require medical or surgical intervention to prevent a listed outcome such as death or hospitalization. The wording is in Section 8.3.2 and comes from 21 CFR 312.32(a).